Comment threads on designs and decks in Claude Desktop on third-party (3P) hold users' remarks on work made with Design and Slides. Claude can mark the threads that it sees as resolved without asking the user. Replying depends on where Claude is working. In a chat, a task, or a scheduled run in the Claude tab, Claude can reply to those threads without asking. In a Code session, it asks before it replies.